# Worked Example: Preparing a Client Review with Claude for Financial Advisors

According to Kitces research cited by Anthropic, a typical advisory practice spends only a sixth of its time in client meetings. The rest goes to assembling information across systems to prepare, plan and document what was discussed. This hypothetical example follows an advisor doing that surrounding work with connectors from Anthropic's Claude for Financial Advisors. A connector lets Claude access a provider's system.

**Checking the custodial picture.** The advisor starts with the Charles Schwab connector, which reaches Schwab Advisor Services custodial data. She looks at alerts and money-movement status to see which clients need attention, then reviews one client's balances, positions, transactions and cost basis.

**Summarizing the household.** With the Envestnet connector, she asks for a natural-language summary of the household's Tamarac accounts, along with a financial plan snapshot from MoneyGuide.

**Working on the plan.** Had her firm used Conquest Planning, she could have turned to its Strategic Advice Manager planning engine inside Claude. That connector supports creating new client plans, reviewing and applying strategies, updating existing plans and preparing for client meetings.

**Adding client context.** Jump, an AI platform for financial professionals, gives Claude the client's meetings, documents and tasks. It also provides Jump-built skills that prepare next steps for the advisor's review, so she reads those proposed steps herself.

**Following up.** A practice using Nevis, the AI platform for wealth management, would have a connector that draws on client information from meetings, documents and communications. Nevis supports both meeting prep and follow-up in Claude.